**Q: What's TTLT? And for a Claude API agent, do I measure it per call?**

TTLT is a name some people use for time to finish: how long until a Claude response is complete. For a single request, you time from sending it to the end of the response.

An agent needs a wider window. The wait that matters there is the whole task, which means every call in the loop plus everything that happens between the calls. Suppose your agent makes several Claude API calls and runs tools in between. Adding up the finish times of the calls leaves out the tool runs and any other gaps, yet the user waits through those too. Start the timer when the task begins and stop it when the task completes.